**Printing batch IDs from a single page in Python**

Looping directly over a list call in the Anthropic Python SDK walks through all pages. A script that wants only the first page of Message Batches, plus a cursor pointing to the next one, can keep the returned page and read two attributes:

```python
from anthropic import Anthropic

client = Anthropic()
first_page = client.messages.batches.list(limit=20)

for batch in first_page.data:
    print(batch.id)
print(first_page.last_id)
```

Async code puts `await` in front of the list call. The page's items are in `data`, while the cursor is `last_id`.